**`client.messages.create` in the "JSON mode" recipe (Python SDK)**

`client.messages.create` is the Anthropic Python SDK call that the Claude Cookbook "JSON mode" recipe (March 3, 2024) uses to send a prompt to Claude. The SDK is installed with `pip install anthropic`, the client comes from `Anthropic()`, and `.content[0].text` reads the reply text. The recipe's model is the legacy `claude-haiku-4-5`.

```python
from anthropic import Anthropic

client = Anthropic()
MODEL_NAME = "claude-haiku-4-5"

message = (
    client.messages.create(
        model=MODEL_NAME,
        max_tokens=1024,
        messages=[
            {
                "role": "user",
                "content": "Give me a JSON dict with names of famous athletes & their sports.",
            },
        ],
    )
    .content[0]
    .text
)
```